# Worked example: a typo linter built on Claude Code, from laptop to CI

A team wants typos caught before a branch merges. Wrapping a non-interactive Claude Code call (`claude -p`) in a build script lets Claude act as a project-specific linter or reviewer.

They add this entry to `package.json`:

```json
{
  "scripts": {
    "lint:claude": "git diff main | claude -p \"you are a typo linter. for each typo in this diff, report filename:line on one line and the issue on the next. return nothing else.\""
  }
}
```

A developer runs it with `npm run lint:claude`. Two details are deliberate. The diff against `main` is piped in, which means Claude can read it without Bash permission. The prompt is wrapped in escaped double quotes so that the script stays portable to Windows.

Next the team moves the check into CI. In CI and other scripted environments, the `--bare` flag makes Claude Code start without loading hooks, auto memory, or `CLAUDE.md`. The CI step becomes:

```bash
git diff main | claude --bare -p "you are a typo linter. for each typo in this diff, report filename:line on one line and the issue on the next. return nothing else."
```

Weeks later, a branch with a very large diff fails the step. The diff exceeded the 10MB limit on piped stdin, so Claude Code exited with a clear error and a non-zero status. The fix for oversized input is to stop piping, write the content to a file, and name that file in the prompt:

```bash
git diff main > changes.diff
claude --bare -p "you are a typo linter. for each typo in changes.diff, report filename:line on one line and the issue on the next. return nothing else."
```